**Getting a background task's output in Claude Code**

A background task in Claude Code has an output file with a path. As of the March 25, 2026 release, version 2.1.83, the preferred way to get at that output was to point the `Read` tool at that file path. The tool that this approach superseded, and which the release marked as deprecated, was `TaskOutput`.